The `/model` command, typed in the dispatch input of Claude Code's agent view, sets a session-scoped dispatch model override. This behavior arrived in v2.1.172. Agent view is the research-preview screen opened with `claude agents` for managing background sessions, and the dispatch input is the field at the bottom of that screen where a prompt describes a new task.